The Go SDK and the Rust SDK are two of Anthropic's official Claude API clients. The Go package path is `github.com/anthropics/anthropic-sdk-go/v2`, its latest version is `2.27.0`, and it uses functional options and context-based cancellation. The Rust SDK, which is in beta, is `anthropic` on crates.io at latest version `0.5.0`. It is an async client whose requests and errors are typed.